**Can I use Resumable Messages without streaming, and is it generally available?**

*I assumed pausing and resuming a response was purely a streaming trick. My backend makes plain non-streaming calls to the Claude API. Am I out of luck?*

You aren't. A request that enables Resumable Messages can pause in either mode, streaming or non-streaming, so your plain calls qualify.

On availability: Resumable Messages is a beta feature of the Claude API, and its beta header is `resumption-2026-10-08`. As a beta feature, it is provided under your agreement with Anthropic, such as the Commercial Terms of Service, together with the Beta Services part of the Service Specific Terms.